**Q: My project has `.cxx` and `.hxx` files, plus some old uppercase `.C` and `.H` ones. I assume the clangd-lsp plugin for Claude Code covers those too, and not just `.c` and `.cpp`?**

Your assumption is right. The clangd-lsp plugin, which brings the C/C++ language server clangd to Claude Code, lists nine supported file extensions in its README: `.c`, `.h`, `.cpp`, `.cc`, `.cxx`, `.hpp`, `.hxx`, `.C` and `.H`. All four of the extensions you named appear there, and the uppercase `.C` and `.H` are listed as entries of their own, next to the lowercase `.c` and `.h`. The plugin is in Anthropic's anthropics/claude-plugins-official repository on GitHub.